The Claude Code Migration Kit's dependency-map prompt directs Claude to build the map with a deterministic script. That script parses the project's dependency mechanism, whether imports, include directives or build files, and emits one edge per line. The prompt rules out having agents read files and report their imports, giving this reason: "you get a different map every run, and you can't verify a nondeterministic artifact."